# Four kinds of change to a quote, compared

In Anthropic's Claude for Manufacturing plugin, the `quote-build` skill tells Claude to handle a revision according to what actually changed. Much of the difference turns on the stored operation record, defined in `hours-ladder.md`, which keeps the rung, path, setup and run per operation as priced.

| What changed | What `quote-build` calls for |
|---|---|
| Price only (a price counter) | Re-price from the operation record. CAD is never reopened and the hours step is never re-run. |
| Quantity | Re-amortize setup from the operation record across the new quantity. |
| Material | Use a new price at a new date, a new scrap allowance, and possibly a new routing. |
| Drawing revision | Return to `rfq-to-quote` step 7 for a new geometry estimate and a new Gate 3, and derive the hours again. |

The first and last rows are opposites, and the reason is the part itself. With a price counter, nothing about the part has changed, so there is no cause to look at geometry or hours again. A new drawing revision, by contrast, can change what every operation cuts, and so the skill does not class it as a counter at all. It describes pricing a new drawing revision on the old revision's hours as the same mistake as pricing it on a superseded routing.

The two middle rows differ in reach. A quantity change spreads the recorded setup over a different number of pieces. A material change brings in fresh inputs, namely a newly dated price and a new scrap allowance, and it may alter the routing as well.